**The paused Daily brief deployment and its cleanup scripts**

The Daily brief deployment on Claude Managed Agents should stay paused during testing. `agents/setup.sh` pauses it on creation, and manual runs still work in that condition. Two scripts handle cleanup: `scripts/reset-state.sh` empties the state store after testing, and `scripts/teardown.sh` removes all six resources (the agent, environment, two memory stores, vault and deployment).